An administrator limited which folders staff may open in Claude Desktop and configured nothing else about command isolation. Developers then complained that commands run from the coding part of the app couldn't use their stored SSH keys or cloud credentials.

Claude Code 2.1.345 (December 10, 2026) included a change for Claude Desktop admins that covers this setup. When only `allowedWorkspaceFolders` turns the sandbox on, sandboxed commands in the Code tab can again read saved SSH and cloud logins. The word "only" is the condition: the change applies where that one setting is the sole reason the sandbox is active. For background, 2.1.341 (December 9, 2026) had changed sandboxed commands to no longer read saved SSH, cloud and similar logins by default. The administrator should check whether anything else enables the sandbox before promising developers access.